**Q: Need a short checklist for judging an AI-built interface. Does Claude Academy have one?**

The lesson "Discernment for user experience", in the course "AI Fluency for Builders", evaluates an AI-built interface on four criteria:

- **Clarity & Mental Model:** whether the language and patterns are ones the intended user would recognize.
- **Information Hierarchy:** whether the most important information is what users see first.
- **Accessibility:** whether the interface passes color contrast, screen reader and keyboard navigation checks.
- **Feedback & Error Handling:** whether it acknowledges user actions and explains what to do when something goes wrong.

Learners apply them to the clinic app they rebuild with AI in the Clinic Wait Time Project, Part 3.